**Onboarding memo: how our Java ticket handler traces each Claude API call**

Welcome to the team. Our handler calls Claude through the Anthropic Java SDK, and we trace it with OpenTelemetry. Every call site follows two habits.

The first is wrapping the call in a span of our own, meaning a named record of one piece of work. We open it with `tracer.spanBuilder(...).startSpan()`, hold it current with `makeCurrent()` in a try-with-resources block, and call `span.end()` in `finally`. Being current during the SDK call is what joins the Claude API's span to our trace. Read from the inside out, the API span belongs to the SDK span, and the SDK span belongs to ours.

The second is labelling the call with a conversation ID. In this SDK the ID is a request option for one call: an `OpenTelemetryRequestOptions` goes inside a `RequestOptions`, which follows `params` as the second argument to `client.messages().create`.

```java
Span span = tracer.spanBuilder("triage_ticket").startSpan();
try (Scope scope = span.makeCurrent()) {
    var message = client.messages().create(params, RequestOptions.builder()
        .openTelemetry(OpenTelemetryRequestOptions.builder().conversationId("conv_42").build())
        .build());
} finally {
    span.end();
}
```

Here `tracer` is our OpenTelemetry tracer, `client` is the Anthropic client, `params` holds the message request, and `conv_42` stands in for the real conversation's ID. When you add a new call site, keep the SDK call inside the `try` block, because that is where `triage_ticket` is current. The block suits other SDK calls as well, such as sending a session event.